Mei-Lin, a backend developer, opens Claude Code one afternoon and finds that it wants her to sign in again. She learns that an administrator signed her out that morning, and she wonders why a coding tool was affected too.

The administrator used the Claude API's Sign Out User endpoint, one of the beta Organization endpoints:

```
POST /v1/organizations/users/{user_id}/sign_out
```

Besides ending a member's sign-in sessions and removing their trusted devices, this call ends the OAuth tokens that were issued to the member for this organization. As a result, apps such as Claude Code must sign in again.

Her membership is intact, because Sign Out User does not remove anyone from the organization. What Mei-Lin has to do is complete a fresh sign-in in Claude Code, and in any similar app whose token for this organization was ended.